The Data Note is the part of the portfolio-rebalance-review drift-analysis template, in Anthropic's Claude for Financial Advisors plugin, that documents the inputs. It lists the systems read and the as-of date each one states. It gives the household total and says whether every account and asset-class subtotal ties to it, or which do not and by how much. It states whether the view is with or without fund lookthrough. Where they apply, it adds the saved portfolio the analytics read, any position proxied or left out at the advisor's direction with its value, and any earlier figure that was superseded and why.